**Q: I'm the admin who just got our LLM gateway running for Claude Code. I assume my part is finished and each developer handles the rest?**

Deployment is only part of the job. Rolling out an LLM gateway (the proxy your organization runs between Claude Code and the model provider) is an administrator task that covers both deploying the gateway and distributing its configuration.

You can distribute the gateway address and credential through managed settings, device management, or an `apiKeyHelper`, so Claude Code picks them up at startup. Developers can confirm it by running `/status`: the `Anthropic base URL` line appears only when a gateway address is set. Developers can also configure Claude Code themselves, using a base URL and credential from the gateway team. Anthropic's guide "Roll out an LLM gateway for your organization" is the admin checklist for both parts.